If the tools of a Model Context Protocol (MCP) server are missing when a Claude Code plugin needs them, there are three things to inspect and one action to take. Inspect the server's configuration for correctness, run `/mcp` to see whether the server is connected, and compare tool names character by character. Names are case-sensitive, so a name like `mcp__plugin_asana_asana__asana_create_task` has to match exactly. After any change to the configuration, restart Claude Code. The plugin-dev toolkit's mcp-integration guide (tool-usage.md, anthropics/claude-plugins-official) gives this advice under the heading "Tools Not Available".